The role settings page at claude.ai/admin-settings/roles is where Owners of a Claude organization manage roles, and it is where the sign-in error `Claude Code access has not been granted for this account` gets fixed. The error affects Claude Enterprise members on the Custom role. An Owner can assign a custom role that grants Claude Code access to one of the member's groups, or can move the member from Custom to a standard role such as User. Once the Owner has made the change, the member runs `claude` and logs in again.